No follow-up request is needed to set an agent in motion if the session create call in Claude Managed Agents (beta) already contains something to act on. In that case the agent loop starts in the same call and the new session's status is `running` from the outset. The trigger is a non-empty `initial_events` array, the events sent at creation. Sending the array with zero entries does not qualify, as it counts as omitting the field.